`created_at_gte` and `created_at_lte` bound a memory version listing by creation time in Claude Managed Agents memory stores (public beta). Memory versions are the immutable snapshots recorded for each change to a memory. Either filter can be passed alone, or both together to define a window. Results from `memory_versions.list` are paginated, with the newest versions first. In the Python SDK, where `start` and `end` hold your chosen timestamps:

```python
for v in client.beta.memory_stores.memory_versions.list(
    store.id, created_at_gte=start, created_at_lte=end
):
    print(f"{v.id}: {v.operation}")
```